**Deltas** is a view inside the **Events** tab of the Inspector, the side panel of the Console session viewer for Claude Managed Agents (Developers and Admins only). It covers only messages that streamed while the page was open. The rest of the **Events** tab presents raw events in server order, with JSON for each event. A separate tab, **Session**, holds the session's details, its metadata and a chart of cumulative cost against the budget.